**Gateway interceptors in OpenShell 0.1.2**

Gateway interceptors are present in NVIDIA OpenShell 0.1.2 but have not been tried in the openshell-policy reference (anthropics/claude-quickstarts). Its architecture document calls them the next thing to prototype. They would give the ceiling check, which holds a policy inside its signed maximum of network access, a home on the gateway side. There it would bind every write to a sandbox's policy, including a person's `rule approve` and `policy update`, closing what the document calls the largest gap in the design.